An inventory assistant for a hardware store deleted its argument validation long ago, trusting a flag in each function definition to keep the JSON on schema. The team now runs it against Claude with the OpenAI SDK.

That trust does not carry over. In the OpenAI SDK compatibility layer for the Claude API, the `strict` flag on a function is ignored, so tool use JSON is not guaranteed to follow the supplied schema. The `name`, `description`, and `parameters` fields are fully supported. The same rules cover both definition styles: `tools[n].function` and the older `functions[n]`, which OpenAI has deprecated in favor of `tools`. Moving between the two styles therefore does not restore enforcement. For strict schema validation, the team should use structured outputs with the native Claude API.